**Adding a budget to a coding agent that already summarizes**

A code migration agent keeps its work in a Claude API message thread, a stored, append-only conversation. It uses threshold compaction (the beta `compact_20260112` edit) to summarize long sessions. The team now wants task budgets as well and plans to add the `task-budgets-2026-03-13` beta header to every call.

That header should not be sent on a thread that uses this edit. With it, the `compaction` block might contain a value in `encrypted_content`. The API serves a create request that carries such a block but doesn't store it, so the new thread started from the summary is never saved.

The team has two paths. It can keep the thread and send `message-threads-2026-08-12` and `compact-2026-01-12` without the task budgets header. If task budgets are required, it sends the conversation without the `thread` field instead.